**List Telemetry Destination Workspaces on Claude Platform on AWS**

On Claude Platform on AWS, List Telemetry Destination Workspaces, which returns the workspaces on a telemetry destination's list, is called with AWS SigV4 request signing. The host is `aws-external-anthropic.$AWS_REGION.api.aws`. The command passes AWS credentials through `--user`, the session token in `x-amz-security-token`, and a workspace ID in `anthropic-workspace-id`.

```bash
curl https://aws-external-anthropic.$AWS_REGION.api.aws/v1/organizations/telemetry_destinations/$DESTINATION_ID/workspaces \
    -H 'anthropic-version: 2026-10-21' \
    --aws-sigv4 "aws:amz:$AWS_REGION:aws-external-anthropic" \
    --user "$AWS_ACCESS_KEY_ID:$AWS_SECRET_ACCESS_KEY" \
    -H "x-amz-security-token: $AWS_SESSION_TOKEN" \
    -H "anthropic-workspace-id: $ANTHROPIC_AWS_WORKSPACE_ID"
```